Claude Sonnet 5.6 reasoned at great length in round two of a four-round session in a debate-practice app. To slim later requests, the developer removes that one thinking block and keeps blocks 1, 3, and 4. The Claude API responds with a 400 error.

On models with preserved thinking, such as Claude Sonnet 5.6, the prefix check doesn't compare thinking blocks as content, but it does require an unbroken run. Every block sent, apart from the first, must follow the same previous thinking block as when Claude produced it. Block 3 originally came after block 2, so placing it after block 1 fails.

| Blocks sent | Unbroken run? |
| --- | --- |
| 1, 3, 4 | No |
| 3, 4 (oldest left out) | Yes |
| 1, 2, 3 (newest left out) | Yes |
| None | Yes |

To lose block 2, the app can leave out block 1 with it.